A week after publishing his gym's website from a Claude chat, Henrik wants to know three things: whether anyone has written in, whether search engines can see the site, and how to point passers-by to it from a poster in the window.

The WeInc connector, which he used to publish the site, covers all three afterwards. Asking "any new enquiries?" lets him read what visitors sent through the contact form. Asking "is my site on Google?" shows whether search engines can read the site. For the poster, he can get a printable QR code that opens the site.

Each of these requests is made in the Claude chat, the same place where he built and published the website.